**If we attach a customer-managed key for EFS and it causes trouble, can we detach it later?**

No, attaching a customer-managed key is permanent. Among the setup choices for Enterprise Frontier Safeguards (EFS, in beta on Claude Platform), which are getting access, attaching a key, and using customer-owned storage, the key is the only optional one. You can leave it out if you aren't sure.

Two side effects come with it. Attaching the key can permanently turn on Access Transparency, the feature that records Anthropic personnel access to the data it covers. It also turns off some features, so check what changes with a key before an Organization Admin attaches one in the Claude Console.